To get fullscreen rendering when your current Claude Code session has restrictions that a restart can't carry over, make the change somewhere else. A session launched without those restrictions accepts `/tui fullscreen`, or `/tui default` for the return trip, and records the choice in the `tui` setting. Sessions started afterward pick up that saved choice. This is the remedy for the message `Cannot switch renderers in this session`.